**Which storage failure can take the product down?**

While planning a failure drill, the team behind a restaurant-reservation voice agent on Claude Platform on AWS lists two scenarios for its Enterprise Frontier Safeguards (EFS, in beta) storage. The outcomes differ by data category.

In the first, Anthropic can't write Sealed Safety Data (encrypted prompts, responses, and model reasoning). Requests to the workspace continue during a grace period of up to 24 hours, after which Anthropic might refuse them. This scenario can stop reservations.

In the second, only the storage for Transcripts (readable prompt-and-response copies) and Safety Correspondence (Safety Cases, Safety Notices, and Safety Case Responses) fails. On Claude Platform and Claude Platform on AWS, that failure alone doesn't block requests. The team does stop receiving Transcripts and Safety Cases there while Anthropic can't write to it.

The drill treats the first as a countdown and the second as a delivery gap.